**Why does the thinking titles beta return a 400 for a HIPAA-enabled organization?**

*Thinking works fine in our HIPAA-enabled org, but as soon as I tried titles, the Claude API gave me a 400. What did I miss?*

Thinking titles aren't HIPAA eligible. In the Claude Messages API, thinking (`/v1/messages` with `thinking`) and adaptive thinking are eligible for both zero data retention (ZDR) and HIPAA readiness. Thinking titles (`display: "titles"`) are ZDR eligible only.

This limit is enforced: a request from a HIPAA-enabled organization that sends the `thinking-display-titles-2026-12-01` beta header returns a 400 error. Drop that header and the titles display setting, and keep using thinking or adaptive thinking without titles.